The intranet of a wholesale nursery has a "learning" tile, and its developer wants it to count how many colleagues have signed up for Claude Academy. So far the number comes from a show of hands at team meetings.

Enrollments can be read through the Admin API. An Enterprise Admin API key needs the `read:academy` scope to read Claude Academy enrollments. Because it is not a Compliance API scope, the primary owner has to select it; an organization owner cannot.

The scope gives the key more than a headcount: what it can read includes members' email addresses. Whoever holds the key can see those addresses, even when the tile displays only a total. The addresses are also useful if the developer later wants to match enrollments with entries in the staff list.